A building surveyor spends most days on site, away from her desk. She wonders how an AI assistant could reach her when it needs a decision that only she can make, and whether it can hold on until she replies.

The Mailopoly plugin, listed in the Claude marketplace on claude.com, describes a feature for this called the Mailopoly Switchboard. The listing presents Mailopoly as the place "where your agents meet" and says that, through the Switchboard, an assistant can message the user in their inbox and on their phone. It also says the assistant can ask a question and wait for the answer. By Mailopoly's account, then, the assistant has two places to reach the surveyor, and the phone is the one she carries on site.